The on-call runbook for a parking-garage assistant has one line for a refused encryption key: "turn it back on." Tonight the key is already on, yet Claude API requests return the 400 error `cmek_key_disabled`. For a customer-managed encryption key (CMEK) on Claude Platform, that error means the key management service refused Anthropic's call, and a disabled key is just the first of four causes, checked in this order:

1. The key is disabled.
2. Anthropic's access to the key was removed. The setup page for the key's provider shows the access that is needed.
3. On AWS KMS, the key policy lists workspaces but leaves this one out.
4. On AWS KMS, an IP condition blocks Anthropic's outbound IP addresses.

The developer rewrites the runbook with all four and notes that two limits apply when access returns.